**Setting effort in a Slack thread and limiting paths on a domain**

To choose how hard Claude works in one Slack thread, a user mentions Claude with `!effort` followed by a level, as in `!effort xhigh`. To permit some paths on a domain and not others, an admin uses path patterns in an access bundle's allowed domains. The changelog for Claude Code 2.1.352 lists both features as additions to Claude Tag.